Every fix to Olu's Model Context Protocol (MCP) server costs her a long wait. She is a data engineer working in Python, and her habit is to change a line, bring up the whole application around the server, and steer it until it happens to call the tool she touched.

The MCP Inspector, a browser-based tool in the Python MCP SDK, supports a tighter development loop. She starts it with `mcp dev mcp_server.py` in an activated Python environment; the command now launches version 2, which needs Node.js 22.19 or later. The loop has four parts:

- Change the MCP server code.
- Test individual tools with various inputs.
- Verify that tools interact as expected, such as an edit followed by a read.
- Debug whatever fails, with no full application set up.